**Choosing a Zoom scope that only creates and updates meetings**

A Zoom app whose job is limited to creating and updating meetings does not need rights to delete them or change settings. The classic scope `meeting:write:admin` would bring all of those rights and more. For specific operations like this, the OAuth scopes-architecture guide in the Zoom plugin (partner-built, in Anthropic's knowledge-work-plugins repository) recommends a granular scope, which is a more narrowly defined permission string. The one that fits is `meeting:write:meeting:admin`:

```javascript
scope: "meeting:write:meeting:admin" // Only create/update meetings
```